**Python snippet for fetching one flagged message from a Safety Case?**

I have the message ID from the case's `transcripts` list.

**Answer:** That ID is the `item_id`. Pass it to the `retrieve` method for review items in the Anthropic Python SDK:

```python
client = anthropic.Anthropic()

item = client.beta.compliance.review.items.retrieve("msg_01XFDUDYJgAACzvnptvVoYEL")

print(item.to_json())
```

The method sits under `client.beta.compliance`; the Safety Cases API is in beta and is part of the Compliance API. The last line prints the result as JSON, with the message and the sender that Anthropic recorded. On Claude Platform, the client has no key argument here because the SDK gets the `flagged_messages:read` access token from your CLI sign-in or federation settings.